After replaying her saved chats, the developer of an astronomy-club question bot on Claude Sonnet 5.5 sees zero lost reasoning and prepares to close the task. A colleague asks how much reasoning those chats sent back in the first place.

That question comes first on every run. The Claude API's preserved-thinking check examines only `thinking` blocks that a request replays, comparing each with the conversation that produced it. A test slice (the set of captured conversations) that never replays a block cannot fail, so its perfect score says nothing about the bot's history handling.

The replay script `drop_block_probe.py` warns when a conversation's maximum replayed-thinking count is zero. The developer reads that count before any other result. If it is zero, the slice is the suspect, and it needs conversations that replay thinking on most turns.